Fatima, an administrator at an online retailer, tries to switch off activity recording for her Claude organization and gets an HTTP 400 back. Her JSON is well formed, so she suspects something other than a typo.

She called `POST /v1/organizations/compliance_settings` on the Claude API with this body:

```json
{"state": {"type": "disabled"}}
```

A `disabled` request that would turn the Compliance API off can be refused when the organization has a feature that requires the Compliance API. The refusal arrives with status 400, and `error.details.error_code` in the response body holds `compliance_api_in_use`.

Fatima's next step is to read the error message, because it says which feature depends on the Compliance API. With that feature's name in hand, she can contact Anthropic support for help.